An engineer at a ticketing startup knows her payment vendor caps how often she can call it. What she cannot decide is how her code should behave when it hits the cap: wait, line requests up, or stop calling for a while.

According to Anthropic's API integration guide, "How to integrate APIs seamlessly" (October 27, 2025), AI tools like Claude analyze API specifications to suggest appropriate backoff strategies (waiting before retrying), request queuing patterns, and circuit breaker implementations (halting calls to a failing service). The suggestions are based on the specific API's requirements.

She can paste the vendor's API documentation into Claude and ask about these cases. The guide illustrates the level of detail: in place of "implement error handling," a team gets "add exponential backoff for 429 responses with jitter to prevent thundering herd."